**Q: My understanding is that being listed in the Claude marketplace doesn't mean Anthropic vouches for how the Aiera plugin's tools behave. Have I got that right?**

Yes. The Claude marketplace listing for the Aiera plugin, which gives access to Aiera's financial data APIs, carries this warning: "Only use plugins from developers you trust. Anthropic does not control which tools developers make available and cannot verify that they will work as intended or that they won’t change." Anthropic therefore states three limits there. It does not decide which tools the developer offers, it cannot confirm that they work as intended, and it cannot confirm that they will stay the same.